`**/traces/`, `report.html`, `state.json` and `trajectory/` are the ignore patterns that accompany the recommended commit of an eval built with `/claude-api build-eval`, the eval-building workflow of the claude-api skill. They are written to `.gitignore`:

```gitignore
**/traces/
report.html
state.json
trajectory/
```

Their job is to stop derived output and bulk output from entering the repository. The runner, inputs, grader and the rest of `.claude/hillclimb/<flow>/` remain tracked.